Each job at a resume-formatting service runs in a small serverless function that makes one call to Claude and returns. Adding a consultation with a more capable model sounds like it would require a queue, stored state and a callback.

Usually it needs none of that. Claude's advisor tool (beta, header `advisor-tool-2026-03-01`) lets the executor, the model doing the task, consult a higher-intelligence advisor model inside the same `/v1/messages` request. The executor's call, the advisor's server-side pass and the executor's continuation all happen before the response comes back, with no extra round trips for the function.

One case breaks the one-request pattern: a turn can pause mid-call, and the application resumes it with a follow-up request. The function should handle that case. Otherwise the change is the beta header plus a tool of type `advisor_20260301`, named `advisor`, with the advisor's model ID, in `tools`.